**Stateless workers and programmatic tool calls: what must the job payload carry?**

*One Go worker calls the Claude API, and a different worker runs the tool and sends the follow-up. The queue message has the conversation and the tool input. Missing anything?*

Yes, the container id. With programmatic tool calling (a tool with `AllowedCallers` declared beside `CodeExecutionTool20260120Param`), the request that follows a pending call is rejected if it omits that id. Store `response.Container.ID` in the payload; it is `""` when the response has no container. The second worker passes it with the `OfString` variant:

```go
next.Container = anthropic.MessageCreateParamsContainerUnion{
    OfString: anthropic.String(containerID),
}
```

Here `next` is the follow-up `anthropic.MessageNewParams` and `containerID` is the stored value. That worker's user message must contain only `tool_result` blocks.